**One working day with the Unpaid Intern plugin**

This timeline places four commands of Unpaid Intern, a Claude marketplace plugin billed in its listing as "a free second brain for work," along an imagined day. The schedule and the people are illustrative, while the description of each command follows the marketplace listing.

**Start of the day.** A project lead named Dana runs `/briefing`. The command covers the day in four parts: what needs her, her calendar, what she is waiting on, and prep for tomorrow.

**After the morning meeting.** Dana has the meeting's transcript, so she runs `/debrief`. This command takes a transcript or notes and turns them into decisions, follow-ups, a meeting row and sources. Had the meeting produced only her own notes, those would also have been a valid input.

**Early afternoon.** A colleague promises to send a revised project plan by Friday. That is a single commitment, which is the job of `/capture`. The command logs one commitment with four details: the owner (the colleague), the date (Friday), the deliverable (the revised plan) and the source (where the promise was made).

**End of the session.** Before stopping, Dana runs `/close`. It produces a day log, the live threads, her unfinished work and the first move for the next session.